Interactive pages that Claude builds in a chat, called live artifacts, normally vanish when Claude Desktop on third-party (3P) deletes that chat for being idle, along with the chat's outputs and its copies of attached files. Some remain on the device: those still in use (from version 20.10192.0), those that another chat also changed (from version 20.3155.0), and those left by chats that were deleted before version 4.16336.0. The key that turns on this automatic deletion of chats is `chatSessionRetentionDays`.